Marta, a data journalist who builds interactive charts, is writing her own rule to catch debug prints in her scripts. She isn't sure how to type the search text, since it contains a dot and an opening parenthesis, and both have special meanings in a regular expression (regex).

The hookify plugin in the GitHub repository anthropics/claude-plugins-official matches its rules by regex, and its example rule `warn-console-log` handles this exact case. The line in the rule's YAML frontmatter reads:

```yaml
pattern: console\.log\(
```

Two characters carry a backslash: the dot, written `\.`, and the opening parenthesis, written `\(`. Escaping them makes each stand for itself, so the pattern matches the literal text `console.log(`. Marta can find the complete rule, which has `action: warn`, in `plugins/hookify/examples/console-log-warning.local.md`.